Marcus is filling in the OpenID Connect (OIDC) form for Claude for Government single sign-on. Four address fields remain, and he is about to type them from memory of a similar Microsoft Entra project.

He should copy them instead. **Authorization URL**, **Token URL**, **Issuer** and **JWKS URL** are the identity provider's OIDC endpoints, and they need to be taken exactly from the provider's OpenID Connect discovery document. That document's address ends in:

```
/.well-known/openid-configuration
```

Since his agency uses Microsoft Entra, he has one quick check: the Issuer ends in `/v2.0`. Marcus opens the discovery document and pastes each value unchanged into the Identity and access page. Saving applies to everyone at once, so he selects **Test sign-in** right after to check the connection with his own account.